**Moving from Claude Opus 4.6 to Opus 4.7: what changes for the `thinking` parameter?**

One value stops working. Claude Opus 4.6 still takes `"enabled"`, the deprecated extended thinking mode with a required `budget_tokens`, and so does Claude Sonnet 4.6. Claude Opus 4.7 and Claude Opus 4.8 refuse `"enabled"` with a 400 error.

The other cases line up across all four models on the Messages API. A request without a `thinking` field gets no thinking, `"disabled"` is accepted, and `"adaptive"` is accepted, letting Claude determine whether and how much to think. Because thinking is off unless you ask, deleting the old budget object would leave Claude Opus 4.7 not thinking at all. Replace it with this:

```json
{"model": "claude-opus-4-7", "thinking": {"type": "adaptive"}}
```